`access_transparency_not_approved` isn't limited to workspaces where Enterprise Frontier Safeguards (EFS) is turned on. A platform that offers EFS to its customers on Claude Platform can get this approval error from a workspace with EFS on, where it comes as a 400 error, and also from its workspace without EFS. For requests refused in the workspace without EFS, the platform follows the rules for customers without EFS.